Two changes to a cloud account link are out of your hands once the link exists in Anthropic's Verification Portal: detaching the account from your Anthropic organization and reassigning it to a different organization. Removing Anthropic's access in AWS, Google Cloud, or Azure accomplishes neither, because the account remains linked afterward. The route for an unlink or a move is a request to Anthropic support or to your account team.